# Briefing: The Cox and Accenture Agentic Go-to-Market Pilot

**Status.** As of Anthropic's June 29, 2026 case study, this system was still in pilot. The case study calls it the most ambitious of the systems that Cox Communications and its partner Accenture were building as Cox rebuilt B2B marketing and sales with Claude.

**Scope.** The capability covers the funnel from a prospect's first signal to contract close. It generates ads and places them through Amazon Ads, builds a landing page tailored to each prospect, and advances the opportunity on its own.

**How it operates.** The team chose not to script every step and left the agent room to define its own process. It tunes itself against goals such as qualified-opportunity conversion and velocity, and persistent memory lets it carry lessons forward. People do not run the funnel. Their role is to validate, oversee, and audit it.

**Limits.** Guardrails cover four areas: brand, action, profitability, and spend. Katherine Mohrig, who leads the Cox engagement at Accenture, gave an example: "You can't spend $10,000 on Amazon ads to acquire this customer who will spend $1,000 total." Within such limits, she said, the agent may decide to place an ad if it believes doing so furthers its goals, and it will generate the ad's content.

**Audience and target.** Cox was running the pilot on small business buyers who purchase a single product digitally, a group that is challenging to serve with dedicated human attention. The target was on the order of 1,000 new customers in four to six weeks.

**Purpose.** Cox meant the pilot to prove a pattern it could repeat across every function. Eric Pace, Cox's Head of AI, said: "It's a blueprint we can apply everywhere, ultimately driving toward our goal, which is to make the company 10x what it is."